**Decision guide: does the Anthropic and Tenex Cyber 101 workshop fit your role?**

Four questions help decide whether "Claude for Security Leaders: Cyber 101 Virtual Workshop with Tenex" suits a given person.

**Is your field on the list?** Anthropic and its partner Tenex aim the session at security leaders and practitioners who are new to using Claude for security work. The named fields include:

- Security operations and incident response
- Application and product security
- Cloud and infrastructure security
- Identity and access management
- Vulnerability management
- Governance, risk and compliance

**Are you missing technical background?** Neither coding experience nor earlier use of Claude is required, because this is an introductory session. It starts from the big picture, continues with a live demo of Claude Security, and only then turns to hands-on work.

**Do you want practice as well as a talk?** The hands-on part is an exercise in triage. Attendees work with Claude on a realistic week of security findings: they sort the findings, rank what matters and decide who fixes what. All of the practice data is fictional.

**Do you need something to bring back to colleagues?** Attendees keep the triage skill and the prompts used in the session, both ready to use with their team, and they leave with a clear first step. The workshop description says the resulting triage workflow can be used with a team the next day.